**What keeps one client's files from showing up in another client's work in the product-legal plugin?**

A flag named `Cross-matter context:` in the practice-level CLAUDE.md, the plugin's practice profile. It is `off` by default. Anthropic's claude-for-legal product-legal plugin stores each engagement in its own folder under `matters/`, and the matter-workspace skill states the rule this way: when the flag is off, a skill working in matter A "**never reads** files in `matters/B/` for any other `B`. Period." The skill calls this "the confidentiality guarantee the setting exists to provide", which makes keeping matters apart the stated reason for having the flag.